**Q: I assumed that Claude Code names my sessions with Haiku. Why is it using Sonnet for that on Google Cloud's Agent Platform?**

Session title generation is a background task, and background tasks go to the small/fast model, which is normally Haiku-class. Agent Platform (formerly Vertex AI) is an exception: Haiku may not be enabled in every project or region, so Claude Code gives this work to the default Sonnet model there. To get Haiku back, point `ANTHROPIC_DEFAULT_HAIKU_MODEL` at a model ID that is available in your project:

```bash
export ANTHROPIC_DEFAULT_HAIKU_MODEL='claude-haiku-4-5@20251001'
```

One other choice changes the background model as well: selecting a primary model, for example with `--model` or `ANTHROPIC_MODEL`, moves background tasks to that model.